**Clearing or rewriting a memory store's description**

To erase the descriptive text on a memory store (a workspace-scoped container for agent memories) in the Claude API, send an empty string in an update request:

```json
{"description": ""}
```

Rewriting the text works the same way, with a non-empty string of no more than 1,024 characters. Both operations go through `POST /v1/memory_stores/{memory_store_id}`, the beta Update a Memory Store endpoint, and the field that carries the value is `description`, which is optional and accepts a string or null.